Code that sends Messages API requests on the Claude API to Claude Haiku 5.5, Claude Sonnet 5.5 or 5.6, Claude Opus 5, 5.5 or 5.6, Claude Mythos 5, 5.1 or 5.2, or Claude Fable 5, 5.1 or 5.2 can get back a successful response with no answer or a partial one. A safety check declined the request in that case. For all of these models the behavior, classifier refusals, is listed as Available rather than beta.